**Which credential can list service accounts?**

An Admin API key will not work for listing an organization's service accounts through the Claude API. The credential that does work is an OAuth access token scoped to `org:admin`. You obtain one by running `ant auth login --scope org:admin`, or through a workload identity federation rule. This requirement applies to the beta List Service Accounts endpoint, reached at `GET /v1/organizations/service_accounts`.